A tool's `description` in the Claude Messages API helps Claude avoid calling the wrong tool when it says when to use the tool and when not to. It can also name the tools to use instead. The description of a project lookup tool, `lookup_project_status`, limits it to questions about one specific project and ends by redirecting permit and billing questions to two other tools:

```text
This tool does not return permit or invoicing information.
Use get_permit_status or get_billing_summary for those.
```